Claude Code's interfaces are the places where a user sends Claude prompts and sees its work. They are the terminal, the desktop app, IDE extensions, claude.ai/code, Remote Control, and CI/CD pipelines. An interface is distinct from an execution environment, which is the machine where Claude actually edits files and runs commands.